Minutes after a Google Kubernetes Engine (GKE) upgrade, the developer of a spreadsheet-cleanup tool sees an error mentioning a `conversion webhook` and considers calling off the evening's work. She is moving self-hosted Claude Managed Agents sandboxes from the Agent Sandbox `v1alpha1` API to `v1beta1`, and in the first few minutes the right response to that error is to retry.

The readiness test asks for all four Agent Sandbox types by names that include the version, in the sandbox namespace `cma`:

```bash
kubectl -n cma get sandboxes.v1beta1.agents.x-k8s.io,sandboxclaims.v1beta1.extensions.agents.x-k8s.io,sandboxtemplates.v1beta1.extensions.agents.x-k8s.io,sandboxwarmpools.v1beta1.extensions.agents.x-k8s.io
```

As soon as the command returns no error, she continues with the rest of the move. The cluster needs GKE 1.36.3-gke.1767000 or a later 1.36 version if it started out earlier than that, so that both API versions are served.